**Delete RBAC Group with curl**

The Claude API's Delete RBAC Group endpoint, available to Claude Enterprise organizations only, can be called with curl:

```bash
curl https://api.anthropic.com/v1/organizations/rbac_groups/$RBAC_GROUP_ID \
    -X DELETE \
    -H 'anthropic-version: 2026-10-21' \
    -H "Authorization: Bearer $ANTHROPIC_API_KEY"
```

`$RBAC_GROUP_ID` supplies the ID of the group, `-X DELETE` sets the method, and the API key travels as a Bearer token in the `Authorization` header. The call cannot delete a group of source type `"scim"` (provisioned by an identity provider) while a directory is connected.